Players settle disputes with a board game rules referee whose answers point to passages in the rulebook. Its developer tried attaching a reuse marker to those passage references, and also to a blank placeholder text block that her template adds at the end.

Neither target works with prompt caching on the Claude API, which stores a request prefix up to a block marked with `cache_control`. Citations, the references to passages, are sub-content blocks, and sub-content blocks can't be cached directly. Empty text blocks can't be cached at all. The fix is to cache the top-level block. With citations, that is the document content block serving as their source material, here the rulebook sent in a user turn. Marking that document lets the referee use citations and prompt caching together.